A platform engineer at a freight company wants his dispatch agent to keep starting helper threads, but he does not want it to define new helper agents at the moment it starts them. The agent is a Claude Managed Agents agent, declared with the `anthropic_beta_agent` resource of the Anthropic Terraform provider.

Agents defined at spawn time are inline agents. The attribute `multiagent.multiagent_20261001.subagents.enabled.inline_agents` controls whether the agent can define them when it spawns session threads. It defaults to enabled, so he has to turn it off:

```terraform
multiagent = {
  multiagent_20261001 = {
    subagents = { enabled = { inline_agents = { disabled = {} } } }
  }
}
```

Removing `inline_agents` from the configuration keeps the current value. If he deletes the line after applying it, inline agents stay disabled. To allow them again, he sets `inline_agents = { enabled = {} }`.